Most AWS machines export `AWS_REGION` and `AWS_PROFILE` for purposes that have nothing to do with Claude. For that reason, the presence of those two variables alone does not make the `ant` CLI send traffic to Claude Platform on AWS. A user who has set only them and expects AWS routing needs a real selector. Exporting `ANTHROPIC_AWS_WORKSPACE_ID` works, as does supplying an AWS API key or passing either `--aws-workspace-id` or `--aws-region`.